**File searches and starting permission mode in the Claude Code VS Code extension**

Choosing the permission mode in which new conversations begin became a setting of the Claude Code VS Code extension on November 5, 2025, in version 2.0.34. A few days earlier the extension had gained control over whether file searches include .gitignored files. That option appeared in the releases of October 30 and 31, 2025 (2.0.30 and 2.0.31), defaults to true, and is named respectGitIgnore.